List Federation Rule Workspaces, the beta Claude API endpoint that shows where a federation rule is enabled, needs an OAuth access token with the `org:admin` scope. Such a token has two sources. One is a command-line login that requests the scope:

```bash
ant auth login --scope org:admin
```

The other is a workload identity federation rule. An Admin API key cannot replace the token from either source.